**Q: C#, Claude beta Messages endpoint. Which types get the `Beta` prefix, and what do I loop over in the reply?**

Message and block types get it. In the Anthropic C# SDK's `Anthropic.Models.Beta.Messages` namespace (version 13.1.0), that covers `BetaUserMessageParam`, `BetaMessage`, `BetaToolUseBlock` and every block param type, meaning the types that describe content blocks in a request.

The blocks in a beta response are `BetaContentBlock`. An unprefixed `ContentBlock` helper union also exists in that namespace, but it is not the element type of the response content. Here `betaParams` is your beta `MessageCreateParams`, one of the names that stays unprefixed:

```csharp
BetaMessage resp = await client.Beta.Messages.Create(betaParams);
foreach (BetaContentBlock block in resp.Content)
{
    // narrow each block with a TryPick* method
}
```